# How to Check a Code Change in anthropics/claude-code-action

These steps follow the CLAUDE.md file of `anthropics/claude-code-action`, the repository for the GitHub Action that runs Claude on issues and pull requests.

**1. Use Bun.** The runtime is Bun, not Node, so tests run with `bun test` and not with `jest`.

**2. Follow the code conventions.** Leave `.js` extensions off imports if you like, since `moduleResolution: "bundler"` does not require them. When your change calls the GitHub API, use the retry logic from `src/utils/retry.ts`. MCP servers are auto-installed at runtime to `~/.claude/mcp/github-{type}-server/`.

**3. Narrow the GitHub context.** `GitHubContext` is a discriminated union type. Call `isEntityContext(context)` first, and only afterward read entity-specific fields such as `context.issue` or `context.pullRequest`.

**4. Remove anything unused.** The project uses strict TypeScript with `noUnusedLocals` and `noUnusedParameters` switched on. An unused variable makes the typecheck fail.

**5. Run the development commands.**

```bash
bun test                # Run tests
bun run typecheck       # TypeScript type checking
bun run format          # Format with prettier
bun run format:check    # Check formatting
```

`bun run format` formats the code with prettier, while `bun run format:check` checks the formatting.

**6. Know what the tests cover.** The tests that live in `claude-code-action` are unit tests. Integration testing takes place in a different repository, named `install-test`, so a passing `bun test` here is a unit-test result.